**Can one set of imports cover regular and beta Claude streams in PHP?**

*Question:* We keep a shared helper that checks `instanceof RawContentBlockDeltaEvent` and `instanceof TextDelta`, both imported from `Anthropic\Messages`. I figured the beta client emits the same classes, so I planned to reuse it unchanged. Any catch?

*Answer:* There is one. The Anthropic PHP SDK has a separate family of classes for beta streaming. When the stream comes from `->beta->messages`, its events and deltas are the `Beta`-prefixed classes in the `Anthropic\Beta\Messages` namespace, while your helper's imports describe streams from `$client->messages`:

```php
// for $client->messages streams
use Anthropic\Messages\RawContentBlockDeltaEvent;
use Anthropic\Messages\TextDelta;
```

Give the beta path its own checks against the `Beta`-prefixed counterparts. If the helper also builds a final message, swap `MessageAccumulator::forMessages()` for `MessageAccumulator::forBetaMessages()` on that path.